Claude Models on Google Cloud (Anthropic managed) shows up in the Google Cloud console as an option labeled **Anthropic managed**. Its management console is the Claude Console at `platform.claude.com`, reached by opening it from the Google Cloud console. Claude Models on Google Cloud (Google managed) is listed as Claude models in Model Garden, and the Google Cloud console itself is where you manage it.